# Secrets and Identifiers in Claude Code Action, Compared

Setting up Claude Code Action involves several values, and they are handled differently depending on whether they are credentials.

| Value | Used for | Where it comes from or goes |
|---|---|---|
| `ANTHROPIC_API_KEY` | API key authentication | Repository secret |
| `CLAUDE_CODE_OAUTH_TOKEN` | OAuth token authentication | Repository secret; Pro and Max users can generate it with `claude setup-token` |
| `.pem` private key | A custom GitHub App | Downloaded from the app settings; must be kept secure |
| Federation rule, organization, service account and workspace IDs | Workload Identity Federation | Workflow file or repository variables |

The first two rows are alternatives. Manual setup with the direct Anthropic API needs one or the other in the repository secrets, and the `claude setup-token` command is run locally.

The third row applies when a custom GitHub App replaces the official Claude app. Once the app has been created from the manifest, by confirming its customizable name and clicking "Create GitHub App", the owner generates the key under "Private keys" and downloads the `.pem` file. Setup then resumes at step 3 of the manual custom-app procedure, which installs the app before the workflow is configured.

The last row differs in kind. Workload Identity Federation authenticates with the workflow's GitHub OIDC token, and its inputs are identifiers, not credentials, which is why they may be written straight into the workflow file.

One feature depends on the choice. Inline comment classification (`classify_inline_comments`) currently needs `anthropic_api_key`. A federated workflow skips the classification and posts unconfirmed inline comments directly.